Leo's agency has a Claude Team plan for its writers and a separate Claude Console organization for its developers. He wants one company login for both and is ready to switch it on this afternoon.

Some work comes first. Before setting up single sign-on (SSO) for a Claude or Claude Console organization, complete any necessary prerequisite steps, such as merging organizations. If Leo can't access platform.claude.com/settings/identity, an Owner on the Team plan can initiate a merge that links the Console organization to the Team plan's parent organization, the entity that stores shared SSO settings. Console organizations can't initiate a merge, and the inviting organization needs verified domains.

Anthropic also advises taking time to test, communicate and plan before enabling domain verification and SSO. With prerequisites done, Leo follows the Help Center guide "Set up single sign-on (SSO)."